Before submitting to a journal, a scientist needs five answers: whether and where to disclose AI use, which uses are covered or exempt, whether an AI tool can be listed as author and who bears responsibility for content, how AI-made figures, images or data are treated, and whether AI is allowed in manuscript review. Claude can be asked to locate the policy, supply the link and answer from that text alone, setting aside prior knowledge. The exercise appears in Claude Academy's beta course AI Fluency for Scientists.